**The deployment's `jwks_uri` key set**

The `jwks_uri` of a self-hosted Claude Managed Agents deployment is the address of its key set. An authorization server's administrator gets that key set and the deployment's issuer URL from the operator, then trusts both for workload authorization grants, the deployment's signed JWTs. A fetched key set is kept for 5 minutes at most. A pasted key set is replaced at once with each whole new set, in any registered client too.